**Turning a lookup function into something Claude can call**

Vendors at a farmers market want to ask an assistant whether to bring canopies on Saturday. The Go developer wraps a weather function for Claude and, in a hurry, discards the second return value with an underscore.

In the Anthropic Go SDK, a tool for the beta tool runner, which runs the tool use loop automatically, comes from `toolrunner.NewBetaToolFromJSONSchema`. Its arguments go in a fixed order: the name, the description, and then the handler function that does the work. The call can fail, so the error deserves a real variable and a check before the tool goes anywhere:

```go
weatherTool, err := toolrunner.NewBetaToolFromJSONSchema(
    "get_weather",
    "Get current weather for a city",
    handler,
)
if err != nil {
    log.Fatal(err)
}
```

Here `handler` is the developer's own function. Once `err` is nil, `weatherTool` can be given to the runner.